A solutions architect scoping a mobile support project for a bicycle rental company has three kinds of question: how to embed Zoom's assistant on Android, how the product works in general, and how the contact center side fits on mobile. He needs to know which guidance covers which.

In the partner-built Zoom plugin, found in Anthropic's knowledge-work-plugins repository, the `virtual-agent/android` skill handles the first kind, Zoom Virtual Agent integration through an Android WebView. For the other two it chains, meaning it points onward to related skills:

- Product-level patterns are in the parent virtual-agent skill, linked as `../SKILL.md`.
- Contact Center mobile scope is in the `contact-center/android` skill, linked as `../../contact-center/android/SKILL.md`.

He uses `virtual-agent/android` for bridge callbacks and URL handling, turns to the parent virtual-agent skill for product-level patterns, and follows the `contact-center/android` link for Contact Center work on mobile.